**Q: One of our locations was closed all month and sold nothing. I figure the report-builder skill in Anthropic's Small Business plugin just drops that row to keep things tidy?**

A: It does the opposite. The skill's sanity checks require that a group with no sales in the period, such as your closed location, appear with a zero rather than vanish. Its reasoning is that a disappearing row reads as a data problem.

A related check covers totals that don't tie. If the grouped rows, such as the per-location figures, don't sum to the total, the skill tells Claude to say so rather than publish a number it can't defend. Both checks happen after the metrics are computed and before the results are shown to the owner.